**We create a vault per user in Claude Managed Agents, and some of them are no longer needed. What's the PHP call to archive one?**

Use `archive` on the vaults resource in the PHP SDK's beta namespace, passing the vault's ID:

```php
$client->beta->vaults->archive($vault->id);
```

A vault is the Managed Agents object that holds credentials for MCP servers. The ID is the `vlt_` value returned when the vault was made with `$client->beta->vaults->create`, so keep it if you plan to archive the vault later. It is passed as a single positional argument. The call lives on `$client->beta->vaults` itself, whereas adding or rotating an individual credential goes through `$client->beta->vaults->credentials`.